Injecting audio into a Zoom Video SDK for Linux session is configured ahead of the join. On the `ZoomVideoSDKSessionContext` object, the Zoom plugin's Linux guide (anthropics/knowledge-work-plugins) sets `audioOption.connect` to `true` and `audioOption.mute` to `false`. The third setting hands over an object implementing `IZoomVideoSDKVirtualAudioMic`, a class the guide calls `MyAudioMic`, by assigning it to the `virtualAudioMic` field. Here `video_sdk_obj` is the SDK object:

```cpp
session_context.audioOption.connect = true;
session_context.audioOption.mute = false;
session_context.virtualAudioMic = new MyAudioMic();
IZoomVideoSDKSession* session = video_sdk_obj->joinSession(session_context);
```